**Design note: one effort level per stage in a Claude Sonnet 5 bug-fixing pipeline**

Our pipeline reads bug reports, sorts them, and attempts fixes. We are moving it to Claude Sonnet 5, whose particular strengths are coding and agentic tasks. The prompts written for Claude Sonnet 4.6 are the starting point, because Claude Sonnet 5 performs well on such prompts out of the box.

The main decision concerns the effort parameter, which sets how much intelligence we get for how many tokens; less capability buys more speed and lower cost. Left unset, Claude Sonnet 5 uses `high`, the same default that Claude Sonnet 4.6 has.

| Stage | Effort | Reason |
|---|---|---|
| Label each report by component | `low` | The task is short, scoped and latency-sensitive, and it is not intelligence-sensitive. |
| Summarize reports for a digest | `medium` | Cost matters here, so we accept some loss of intelligence for fewer tokens. |
| Fix ordinary bugs | `high` | This level balances token usage and intelligence for most use cases. |
| Fix the hardest bugs with an agent | `xhigh` | This is the recommended level for the hardest coding and agentic use cases. |

We hold `max` in reserve. It provides absolute maximum capability with no constraints on token spending.

**Risk.** Claude Sonnet 5 follows effort levels strictly, especially the lower ones. At `low` and `medium` it does what was requested and does not extend beyond it, which is good for the latency and cost of the first two stages. Moderately complex work at `low` runs some risk of under-thinking, so anything harder than labeling stays out of that stage.